A staking accountant wants to count the reward entries that a TRES Finance rollup rule targets. The rule shows its type in capital letters, so she is about to paste that capitalized value into a query filter.

She needs to change the case first. According to the tres-rollup-review skill in the TRES Finance plugin for Claude Code, the `subTransaction` filters `type` and `type_In` take the lowercase FinancialAction value, such as `"gas"`, `"fee"` or `"reward"`. That is the opposite casing from the rule's UPPERCASE `subtxType` enum.

With the lowercase value, a rule's `subtx_type` can be counted exactly:

```graphql
type: "reward"
```

The list form covers fee rules. A rule set to `fees: ONLY`, which keeps only GAS/FEE sub-transactions, is roughly equivalent to this filter, though the skill marks the match as approximate:

```graphql
type_In: ["gas", "fee"]
```